**Beta iteration rules for MCP extensions**

Beta iteration under SEP-3392 (created 2026-09-25) is run by a Model Context Protocol (MCP) extension's own Extension Maintainers, who approve changes without further Core Maintainer review. Extensions SHOULD prefer additive changes, such as new optional fields or capability flags. Breaking changes are allowed, but they SHOULD be infrequent and batched, and maintainers SHOULD announce each one in the Working Group or Interest Group channel before merging it. Every breaking change MUST appear in a changelog with the revision that introduces it.